`enabled` is the `bool` key in the Python Agent SDK's `SandboxSettings` that turns on sandbox mode for command execution. It defaults to `False`. The sandbox depends on platform support, and on Linux it also needs tools like `bubblewrap` and `socat`. If an enabled sandbox fails its startup check, the Python default is to run commands unsandboxed with a warning on stderr.

```python
from claude_agent_sdk import ClaudeAgentOptions

options = ClaudeAgentOptions(sandbox={"enabled": True})
```